Passing `expires_in_seconds` to `client.files.upload` in the Anthropic Python SDK (0.124.0 or later, no beta header) creates a Claude Files API file that expires. The object returned by the call reports the resulting expiry time in its `expires_at` attribute. In this example, the value 86400 makes the file expire one day after upload.

```python
import anthropic
from pathlib import Path

client = anthropic.Anthropic()

temporary = client.files.upload(
    file=Path("report.pdf"),
    expires_in_seconds=86400,
)
print(f"Expires at: {temporary.expires_at}")
```